Linked billing (beta) leaves the next move to the platform when Anthropic refuses a request because the customer's Claude Console organization can't be billed. One option is to pause the feature until the customer acts. The other is to cover the usage by resending the request as platform-paid, which means sending it without `billing_policy`. A platform that covers the usage should tell the customer for how long it will do so.